Anthropic Human Review becomes a setting that an Organization Admin can turn off once the organization accepts the Enterprise Frontier Safeguards (EFS) terms. EFS is in beta, and on Claude Platform on AWS it is set up in the Claude Console. The option matters for customer-owned storage, meaning your own bucket: that storage needs Anthropic Human Review off, and people at your organization must then review Safety Cases.